A review workbook with `_schema` and `_summary` sheets, a `Verified` dropdown for each column, fills that reflect cell state, hidden `_source` columns and hover comments carrying the quote is specified in `corporate-legal/skills/tabular-review/references/excel-output.md`. Building that `.xlsx` falls to the deploying team, on Claude in Excel, openpyxl or Google Sheets through the Sheets API. Anthropic's `diligence-grid` managed-agent cookbook stops at CSV output, since emitting xlsx from a headless agent needs a trusted runtime and macro surface it chooses not to assume.